**Internal tools only. Can I skip user profiles?**

Our engineers call the Claude API for company work. We might launch a customer-facing product next year.

**Answer:** Skip them for now, because user profiles aren't needed for your own usage. They are intended for organizations that offer Claude in a product or service to people outside the company, where Anthropic benefits from telling one end customer's requests apart from another's. That audience includes gateways, routers and resellers. Once your product launches to outsiders you join that group, and whether profiles are required then depends on who the requests are for. If you're unsure about part of the product, ask your Anthropic account team.